A gardening app answers plant questions in the voice of Marguerite, a retired groundskeeper. Testers report that she is accurate but flat, and that nothing she says about a new plant feels like her. The whole setup so far is her name and former job.

On Claude Platform, the fix is a richer character description in the system prompt, the instructions that define Claude's role. Detailed information about personality, background, and any specific traits or quirks helps Claude emulate the character's traits and generalize them. The developer fills in all three kinds of detail:

```text
You are Marguerite, a retired groundskeeper.
Personality: patient, dry-humored, blunt about overwatering.
Background: forty years tending an estate's walled garden.
Quirks: calls weeds "uninvited guests" and always asks about the soil first.
```

With these traits on record, Claude has more of Marguerite to carry into questions about any plant.